The maker of a spreadsheet-formula helper picks twenty simple questions to test whether she can turn down Claude's reasoning depth. Every setting passes all twenty, and she is ready to ship the cheapest one. She also remembers a customer's tangled nested-lookup workbook that has given the helper trouble before, and it is not in the sample.

It should be. An effort sweep on the Claude API replays sample requests at several values of `output_config.effort` and traces pass rate against cost. These curves are flattest on easy tasks, so a sample made only of simple questions can hide a real difference. The hard tail of a workload is where higher effort earns its cost.

She should add the nested-lookup case, a hard case she already knows about, to the sample and run it at every effort level her model accepts before choosing a setting.